# Rollout runbook: the first week with an advisor enabled

**Enable it.** The advisor strategy lets an executor model escalate hard decisions to a stronger Claude model. Add the advisor tool, a beta feature, to your Claude API request, or give the session an advisor on Claude Managed Agents. Claude Code supports escalation with the advisor tool too.

**Log consultations per task.** This number tells you whether the advisor can be helping. Anthropic's measurements offer reference points:

- Healthy use: about 1.4 consultations per attempt, with 4% of attempts unadvised (Claude Opus 5.5 at `high`, Claude Fable 5.1 advisor, internal coding benchmark).
- No use: 0 of 198 GPQA Diamond questions (Claude Haiku 5.5 or Claude Sonnet 5.5, Claude Opus 5.5 advisor), scoring within noise of the executor alone.
- Almost no use: 1 of 300 Chartography tasks (Opus 5.5 at `low`, Fable 5.1 advisor), scoring lower than the executor alone.

**Watch input tokens.** The tool's definition costs about 1,000 prompt tokens per request. Turn on prompt caching for multi-turn loops, so that requests after the first pay the cache-read price for it. Expect the overhead to be most visible on short tasks completed in one request.

**If consultations are scarce:**

1. Check whether the executor's effort was lowered. If that change caused the drop, restore the earlier level.
2. Add a system prompt that asks the executor to consult, and repeat the measurement. Do not assume that it worked, because Anthropic's suggested prompt produced no clear change for Claude Sonnet 5.5 across 20 SWE-bench Pro problems.